Reading all of the data before tagging any of it with codes is the first of six steps for synthesizing qualitative research. After this familiarization come initial coding, theme development, theme review and theme refinement, and the work ends with a report. The method is thematic analysis, which the synthesize-research skill in the product-management plugin of Anthropic's anthropics/knowledge-work-plugins repository names as its core approach to qualitative material.